**We're freezing automation during a database migration. Can I stop a scheduled agent from firing but still kick it off by hand?**

Pausing does exactly that. For a scheduled deployment in Claude Managed Agents (beta), which runs an agent on a cron schedule, the Python SDK call is:

```python
client.beta.deployments.pause(deployment.id)
```

From that moment, scheduled triggers are suppressed, while manual runs through the `run` endpoint remain allowed. For your migration, keep in mind that a pause leaves in-flight work alone: a session started by an earlier run keeps going. The deployment's `paused_reason` becomes `{"type": "manual"}`, and that field is cleared once you unpause.